Market analyst Jun wants one agent to split a competitor review across several workers and keep going while they run, instead of covering each company in turn. The Claude Cookbook recipe "Multi-agent teams under latency pressure and budgets" (Python, Messages API) gives the lead agent the client-side tool `create_subagents`, which spawns helpers that work in parallel and returns immediately with their ids. Both of its parameters are required:

```python
{
    "base_instruction": {"type": "string"},
    "per_helper_instructions": {
        "type": "array",
        "items": {"type": "string"},
        "minItems": 1,
        "maxItems": MAX_HELPERS,
    },
}
```

The recipe sets `MAX_HELPERS = 4` as a cost guard. Each helper receives `base_instruction` plus its own entry of `per_helper_instructions`, so the shared review criteria go in the first and one company goes in each entry. Helpers have the same task tools as the spawning agent and report their findings back when they finish.